`onRawDataFrameReceived()` is the callback through which raw video frames arrive in the Zoom Windows Meeting SDK. If it never fires, or if `onRawDataStatusChanged()` fires with no frames, the Zoom plugin's troubleshooting guide offers a five-item checklist. Call `StartRawRecording()` after joining the meeting. Subscribe to video streams with `Subscribe(userId, Raw_Video_On)`. Implement the `IZoomSDKRendererDelegate` interface correctly. Create the raw data helper with `CreateRawdataRenderer()`. Set the renderer delegate with `setRawDataResolution(...)` and `subscribe(...)`.